**Text in a response does not mean Claude has finished**

A Claude API reply can begin with prose and still be waiting for tool results. The sentence "Now let me get the Q3 expenses for all engineering team members:" came from claude-sonnet-4-6 just ahead of eight tool calls, in the non-PTC baseline of the Claude Cookbook's November 24, 2025 tutorial on Programmatic Tool Calling (PTC). To tell an interim remark from a final answer, that Python agent reads `response.stop_reason`. It extracts the final text when the value is `end_turn`. A response that asks the application to run tools, with or without accompanying text, carries the value `tool_use`.